**A key check that ran out of time**

Every 400 response makes Kenji's provisioning job give up and open a ticket, on the theory that a 400 always means bad input. Last night it filed a ticket for a request that attached the company's encryption key to a new Workspace, though nothing in the request looked wrong.

Kenji should check `error.details.error_code` in the response from the Claude API's Create Workspace endpoint, `POST /v1/organizations/workspaces`. The code `external_key_validation_timed_out` arrives with HTTP status 400 and means that Anthropic's validation of the External Key, the customer-managed key named in `external_key_id`, did not finish in time. The request was refused.

The remedy is to wait a moment and send the request again. His job can retry on this code after a short pause. A different code, `external_key_validation_failed`, means the key actually failed validation.